**The `env` block in the console's Claude Code JSON**

`env` holds environment variables in the JSON on the Enterprise Admin Console's **Claude Code** page, and Claude Code applies certain kinds of them. Variables that turn off a feature or telemetry to Anthropic, such as `DISABLE_TELEMETRY` and `CLAUDE_CODE_DISABLE_BACKGROUND_TASKS`, apply when the value is `1` or `true`. Timeouts and size limits, such as `BASH_MAX_TIMEOUT_MS`, apply as whole numbers. `OTEL_RESOURCE_INCLUDE_HOST`, which adds the computer's name to OpenTelemetry data, accepts `1` or `true` and also `0` or `false`.